A garden center's website answers plant-care questions with Claude. Its C# developer wants to look at the HTTP response behind each answer and has started rewriting the call by hand with a general-purpose HTTP client.

That rewrite is unnecessary, because the Anthropic C# SDK can return the HTTP response of a Claude API call itself. Writing `WithRawResponse` between the client and `Messages` is the whole change to the call. The argument stays an ordinary `MessageCreateParams` with `Model`, `MaxTokens` and `Messages`, here addressed to `claude-opus-5-6`. The result is declared with `using var`:

```csharp
using Anthropic;
using Anthropic.Models.Messages;

AnthropicClient client = new();

using var response = await client.WithRawResponse.Messages.Create(new MessageCreateParams
{
    Model = "claude-opus-5-6",
    MaxTokens = 1024,
    Messages = [new UserMessageParam { Content = "Why are my basil leaves turning yellow?" }],
});

Message message = await response.Deserialize();
```

`response` is the raw HTTP response, and `Deserialize()` produces the usual `Message` object from it.